Another mod on Felix's machine asks only for the managed settings, and Felix's own Claude Code mod keeps rewriting the answer even though he meant to touch only the combined result.

The `settings.read` hook in his mod can tell the two cases apart through `e.source`. When a mod asks for a single source, as in `$.settings.read({ source: 'policy' })`, `e.source` is a string naming it, and `e.layers` (Claude Code v2.1.304 or later) holds that one layer only. When Claude Code or a mod reads the merged settings, `e.source` is absent.

```javascript
on('settings.read', async ($, e, next) => {
  const read = await next(e)
  if (e.source || !read.value) return read
  return { value: { ...read.value, spinnerTipsEnabled: false } }
})
```

On a Team or Enterprise login or a managed machine, the built-in guard can skip this hook in a mod Felix installs or loads with `--plugin-dir`.